**A `thinking` block's text stays off the screen in the sample loop**

A `thinking` block is stored by the sample Python async tool loop but never printed. That loop, an example of async tools on the Claude Messages API, where Claude keeps working while a slow tool runs, prints `text` blocks and nothing else. As a result, any text from Claude that comes back inside a `thinking` block isn't shown to the user, even though it is part of the `content` saved in `messages`.